At a design agency, Hannah built a chat bot that tells staff when their ask for more Claude usage has been decided. Staff now complain about hearing the news twice, once from the bot and once in an email.

The email comes from Anthropic. In a Claude Enterprise organization, Anthropic by default emails the member when their spend limit increase request is approved or denied. The Claude Enterprise Admin API, in public beta for Enterprise plans with usage credits enabled, lets Hannah turn that message off on a given call. She passes `suppress_notification: true` when calling `POST /v1/organizations/spend_limit_increase_requests/{id}/approve` or `POST /v1/organizations/spend_limit_increase_requests/{id}/deny`, both of which need the `write:spend_limits` scope. Her bot's message is then the only notice. If she leaves the option out, the default applies and the member receives Anthropic's email.